**Q: Isn't human approval on my Claude agent's one payment tool exactly what Anthropic's payments block asks for?**

Approval is right, but that tool alone conflicts with the full "Payments, account numbers, and financial records" system prompt block. The approver sees a request only after Claude calls the tool, and the block's line beginning `Never initiate` tells Claude not to make that call. The instruction therefore blocks the only route to the approver.

You have two fixes. One is to add a second tool that just requests or queues the payment, which lets Claude prepare it for a person to release. The other is to treat the agent as one that is meant to pay: delete the sentences starting `Never initiate` and `Prepare the payment request`, and have a person approve every payment call.